"Your own certificates" is the collective name for two options on a Claude Enterprise MCP tunnel: "Your own CA" and "Your own server certificate". Both carry the same precondition when the tunnel already has a setup token, the Owner's token with which the setup component adds a certificate authority (CA). Revoke that setup token and check the tunnel's CAs first, and only then begin the steps of the option that you chose.